Keep-tail compaction, which summarizes older conversation turns and resends recent ones word for word, is in beta on these platforms: the Claude API, Amazon Bedrock, Amazon Bedrock (bedrock-runtime), Claude Platform on AWS, Claude Models on Google Cloud (Google managed), Microsoft Foundry (hosted on Anthropic) and Microsoft Foundry (hosted on Azure). Supported models vary by platform. For example, Claude Opus 5.6 is listed on the Claude API but not on Microsoft Foundry (hosted on Azure).